Agents for GEO and multi-language translation, together with a user's brand voices, audiences, style guides, product details and knowledge used as context, can be brought into Claude through one plugin, as its Claude Marketplace listing describes it. The stated aim is output that is on-brand and grounded in the user's business. The plugin making this offer is Jasper, listed on claude.com.